**`inferenceFoundryBaseUrl`**

`inferenceFoundryBaseUrl`, labeled **Azure AI Foundry base URL**, routes Microsoft Foundry traffic from Claude Desktop on 3P through a gateway or proxy that you operate. Its value is the gateway's base URL with any path included, for example:

```
https://llm-gateway.example.com/foundry
```

In the Claude and Code tabs, that URL takes the place of the default endpoint `https://<resource-name>.services.ai.azure.com/anthropic`. Setting it does not remove the need for `inferenceFoundryResource`, the Microsoft Foundry resource name, which remains required.